`META_DATA_AUDIO` is message type 23 in the Zoom RTMS enum `RTMS_MESSAGE_TYPE`, and it carries audio metadata from server to client. Four more server-to-client metadata types follow it, and the RTMS data-types reference in the partner-built Zoom plugin for Claude describes each of them as reserved. They are `META_DATA_VIDEO` (24), `META_DATA_SHARE` (25), `META_DATA_TRANSCRIPT` (26) and `META_DATA_CHAT` (27).